**`403` with `Invalid Host` when connecting through a tunnel**

If Claude fails to connect to a tunneled local MCP server and the response is `403` with `Invalid Host: <hostname>`, the request arrived with the tunnel's hostname in its `Host` header. The server rejected it because its check admits just three values: `localhost`, `127.0.0.1`, and `[::1]`. That check is the DNS rebinding protection built into `createMcpExpressApp()`, a function of the MCP TypeScript SDK.